**Q: A teammate told me a Zoom Meeting SDK local recording on Windows simply stops when the drive runs out of space. True? And can I detect it?**

Your teammate is right: the recording will stop if the disk is full. The Windows local-recording guide in the partner-built Zoom plugin (Anthropic's knowledge-work-plugins repository) advises monitoring for `Recording_DiskFull`, the value of the `RecordingStatus` enum that signals a disk full error. Local recording status changes reach the app through `onRecordingStatus` on its `IMeetingRecordingCtrlEvent` listener, so that callback is the place to watch for it.

```cpp
virtual void onRecordingStatus(ZOOMSDK::RecordingStatus status) override;
```